**Questions and answers: quant, operations and engineering work in "The AI investment firm"**

Anthropic's guide "The AI investment firm" divides the work of each seat, or function at a financial firm, between Claude and the team. These questions concern one seat from each of the front, middle and back offices.

*Which seats give Claude work on code?*
Two seats mention code by name. Quantitative research, in the front office, has Claude take on signal code. Engineering, data, and security, in the back office, has Claude take on code review.

*What else does Claude do for quantitative research?*
Data exploration and backtests complete its list. According to the guide, coming up with new ideas to test stays with the team.

*What is Claude's full list in engineering, data, and security?*
It has four entries: migrations, tests, code review and alert triage.

*Who decides what ships?*
The team does. Anthropic's guide keeps both architecture and what ships with the people in the engineering, data, and security seat.

*How is operations work divided?*
Operations is a middle-office seat. Claude takes on break investigation, inboxes and statement checks there, and the team decides which breaks matter.

*Do backtests and tests belong to the same seat?*
They do not. Backtests are listed under quantitative research, and tests are listed under engineering, data, and security. Both appear among the tasks that Claude takes on.